**Jason Clinton's telemetry requirement for agent environments**

Jason Clinton's guide "Zero risk isn't the job: a CISO's guide to agentic AI" lists, among the requirements any agent environment should meet, that telemetry goes to the organization's SIEM over OpenTelemetry. A SIEM (security information and event management system) is where an organization already investigates things, and there agent actions have to be distinguishable from user actions. Clinton, Anthropic's Deputy CISO, also specifies the delivery: the vendor should provide "a stream you can point somewhere, not a dashboard you have to visit."